# Troubleshooting: a request was sent to the MCP SDK Working Group but belongs elsewhere

The SDK Working Group coordinates the official Model Context Protocol (MCP) SDKs, but several neighbouring jobs fall outside its scope. These cases show where each one goes.

**A bug report or pull request for one official SDK needs attention.** Issue triage, PR review, and releases belong to that SDK's own maintainers, as do its versioning and API design. Look them up in MAINTAINERS.md in the modelcontextprotocol/modelcontextprotocol repository.

**The protocol itself should change.** The SDK Working Group implements accepted SEPs and owns no part of the specification. A SEP is a proposal made through the SEP process, which is how protocol changes are put forward, and such changes are owned by the relevant working group or the Core Maintainers. If the problem is an ambiguity found during implementation, the SDK Working Group does help: it is a forum where per-language maintainers compare experience and surface ambiguities back to Core Maintainers.

**A conformance test needs to be written.** The Conformance Testing project at github.com/modelcontextprotocol/conformance owns the suite. The SDK Working Group consumes its results, since tier assignments depend on conformance scores, and it reports gaps in test coverage back to that project.

**The SDK is a community or third-party project.** An SDK that lives outside the modelcontextprotocol GitHub organization is not governed by the SDK Working Group.

**The question is about the order in which a transport change reaches the SDKs.** This one is shared. Transport implementations make up a substantial part of every SDK, so when a transport SEP lands, the SDK Working Group works out rollout sequencing with the Transports Working Group.